**A password or key ended up in an organization plugin**

If a plugin in a Claude Team or Enterprise organization shipped with a password or key in one of its files, the first action is to change that credential, because others may already hold a copy. The file then has to go from all versions, which neither a corrected upload nor a revert accomplishes: old versions are retained. An outer plugin whose folder holds, or once held, this plugin carries the same files in its own versions and must be replaced afterward. The only removal method is delete and add again.